**Q: I broke our team's Claude Data dashboard with some edits. Can I look at an old version without making things worse, then roll back?**

Yes, previewing is safe. To roll back:

1. Open the dashboard and open its version history.
2. Select a version. The preview is read-only and leaves the dashboard unchanged.
3. Click "Restore."

Restoring affects more than your own view: the dashboard returns to that version for everyone who opens it. The restore itself is logged as a separate entry in version history. Access level matters too. People with view-only access to a Claude Data dashboard can't edit it, and they can't restore a version either.